An IAM policy that lacks a required S3 action is what to look for when Zoom Video SDK is refused access to your Amazon S3 bucket. Compare the policy with the actions in the Cross Account Access setup: `s3:ListBucket`, `s3:GetBucketLocation`, `s3:GetObject`, `s3:PutObject`, and `s3:DeleteObject`. Missing S3 permissions are the stated cause of the "Permission denied" error in Bring Your Own Storage (BYOS), according to the partner-built Zoom plugin's BYOS guide in Anthropic's knowledge-work-plugins repository.